A team that wants one Claude Managed Agents agent to draw on many skills has a limit to plan around: 500 references per agent object. A list of 500 fits, and a list of 501 is over the maximum. An agent that uses no skills can omit the list, because it is optional. These references are stored in the agent's `skills` array.